A choir-rehearsal scheduler is moving its hand-clicked Claude setup into Terraform, and Bram has an empty provider block plus two questions: what has to go in it, and where the values come from.

On the Claude API, the Anthropic Terraform provider needs `organization_id` in every `provider "anthropic"` block. Bram can copy the ID from the Organization settings page in the Claude Console or read it from the output of `ant auth status`. A second argument, `workspace_id`, is optional and adds a check of the workspace. Its value starts with `wrkspc_` and is listed under Workspaces in the Claude Console.

```hcl
provider "anthropic" {
  organization_id = "00000000-0000-0000-0000-000000000000"
  workspace_id    = "wrkspc_00000000000000000000000"
}
```

This shape is specific to the Claude API, since the cloud platforms use other arguments. A block that uses an Admin API key can't set `workspace_id`.